**Troubleshooting: Claude has no memory of the previous message**

**Symptom.** A user greets a chat app built on the Claude Messages API and asks a follow-up question. The answer reads as though the earlier exchange never happened.

**Cause.** The app sent only the newest message. By default the Messages API is stateless, and each request has to contain the entire conversation.

**Fix.** Put the earlier turns into `messages`. This Python SDK call includes them:

```python
message = anthropic.Anthropic().messages.create(
    model="claude-opus-5-6",
    max_tokens=1024,
    messages=[
        {"role": "user", "content": "Hello, Claude"},
        {"role": "assistant", "content": "Hello!"},
        {"role": "user", "content": "Can you describe LLMs to me?"},
    ],
)
```

To reproduce the problem in a test, you can type the earlier `assistant` turn by hand, since such turns need not originate from Claude. Keep a `user` message at the end. An `assistant` message in the final position is a prefill, meaning text for Claude to continue. Only Claude 4.5 and earlier models that aren't retired on your platform accept one, and `claude-opus-5-6` returns a 400 error.

**If the app uses message threads.** This beta feature lets the API hold the conversation so that later requests carry only new messages. A thread is best-effort and short-lived. Expect it to expire 5 minutes after the last response the API stored, and know that the API deletes each thread at most 1 hour after it was last used. A user who steps away and returns may outlast the thread, so the app has to keep its own complete copy of the conversation.